**`/statusline` in Claude Code**

`/statusline` is the command behind the customizable status line that Claude Code 1.0.71 introduced. It lets users add their terminal prompt to Claude Code. The input supplied to the status line grew in a later release: as of Claude Code 1.0.85, the status line input includes session cost info.

```
/statusline
```